Sustained-failure auto-disable is the rule that switches off a Claude Managed Agents (beta) webhook endpoint whose deliveries fail continuously for a sustained period. The endpoint gets the reason `auto-disabled after sustained delivery failures`. What counts is how long the failures have run without interruption, and the number of deliveries plays no part. A single `2xx` response resets the window, so one event that fails intermittently can't disable the endpoint.